All model traffic at a mid-sized publisher passes through an internal proxy. The systems administrator is about to restrict which services Claude Code may use on company machines, and she needs the proxy to stay among the permitted routes.

Claude Code's `allowedProviders` managed setting, available from v2.1.285, names the services a managed machine may reach Claude through. A session set up for a provider outside the list is refused at startup, so the proxy has to be allowed explicitly.

Allowing an LLM gateway or proxy takes two steps. First, she adds the value `"customEndpoint"` to the `allowedProviders` list. Second, she sets the gateway's URL in the managed `env` block. That block must belong to the same managed source that holds the list, so she writes both pieces into one source and deploys them together.